# Design note: reading the `send_slack_message` example

Anthropic's agent-sdk-workshop uses a small Slack tool to show what a Python Agent SDK tool consists of.

```python
@tool(
    "send_slack_message",
    "Send a message to a Slack channel. Use for notifications and alerts. "
    "Returns confirmation, does not wait for replies.",
    {"channel": str, "message": str},
)
async def send_slack_message(args: dict) -> dict:
    channel = args.get("channel", "")
    message = args.get("message", "")

    # For the workshop: mock it. In production: call the Slack API here.
    return _text_result(
        f"[MOCK] Would have posted to #{channel}:\n{message}"
    )
```

**The decorator describes the tool.** Its three arguments come in order: name, description, schema. The description guides the model, and this one states what the tool does, when to use it, and that it will not wait for replies. The schema, `{"channel": str, "message": str}`, uses ordinary Python types to declare two string inputs.

**The body reads its inputs.** Both values come out of the `args` dict through `args.get`, with an empty string as the fallback.

**The action is a placeholder.** No message leaves the workshop version of this tool. Called with the channel `ops`, it returns text beginning `[MOCK] Would have posted to #ops:` followed by the message. The comment marks the spot where production code would call the Slack API, so the mock text is not evidence of a delivered message.

**The result has a fixed shape.** A tool in the workshop library has to return `{"content": [{"type": "text", "text": "..."}]}`. The example does not spell that dict out, because the workshop's `_text_result` helper produces it from the string.